At a manufacturing firm, only the purchasing agent should reach the supplier ordering tools. The gateway currently admits any authentic token addressed to it, and an agent written by the design team just placed an order.

In self-hosted Claude Managed Agents, the server signs an agent identity token, a short-lived JWT, for an audience, which is the URL naming a receiver. Any agent's author can ask for a token for that audience, so an authentic token with the right `aud` doesn't show that this agent is permitted.

The gateway needs an access rule that allows the `agent_id` claim, and it should refuse requests that no rule allows. That claim holds the agent's ID in the API, such as `agent_011CYm1BLqPXpQRk5khsSXrs`. Base each agent's rules on it. If the purchasing agent delegates to subagents that call the tools, those subagents need rules for their own IDs.